You cannot make Azure refresh a managed identity token ahead of schedule. Azure caches one token per resource for the token's lifetime, and the gap from `iat` to `exp` can reach 24 hours. For Workload Identity Federation with the Claude API, the adjustment therefore happens on Anthropic's side: the federation issuer registered for the Microsoft Entra tenant has to accept day-long tokens, which is done with `max_jwt_lifetime_seconds: 86400`. Accepting them has a price, because a stolen Entra token stays exchangeable over a longer period. The response to a leak is disabling the federation rule.